Luis, a cloud engineer at a retailer that uses Claude Platform on AWS, has several AWS KMS keys: some multi-Region, some in other Regions, and one in a central security account. He must pick one to encrypt a new project area and work out what value to send.

The parameter is `external_key_id` in Create Workspace (`POST /v1/organizations/workspaces`, beta organization API), which needs customer-managed encryption keys (CMEK) enabled for the organization. On Claude Platform on AWS, the value for an AWS KMS key is the key's ARN. The organization's own key must be a single-Region key in the same Region as the Workspace, which rules out the multi-Region and other-Region keys.

A key outside the Workspace's AWS account, like the central one, can be attached only by updating an active Workspace. The attachment is write-once.